Inside an `anthropic_access` event from Access Transparency, `resource_details.id` holds a message ID that begins with `msg_`. It is the same value that the Claude Messages API returns in the `id` field of every response body, so it shows which request Anthropic personnel viewed. The field sits in the event's `resource_details` object:

```json
{
  "resource_details": { "type": "message", "id": "msg_0ExampleExampleExample" }
}
```